Comparing activity from one week to the next suits a bar chart, while a trend in weight, pace, or heart rate over time suits a line chart, and movement toward a goal or milestone suits a progress indicator. Claude for Android can place all three inside the chat as native Android charts, and a tap on any chart element brings up details for that point. These are Claude's health visualizations, built from Health Connect data and offered in beta only to US users with Android 14 or later on a Pro, Max, or Ultra plan.